**Q: Python example for starting a Managed Agents session with a GitHub repo mounted?**

Pass a `github_repository` entry in `resources` when calling `client.beta.sessions.create`. In this Python SDK example for Claude Managed Agents, `client` is `anthropic.Anthropic()`, `reviewer` is an agent you already created, `env` is an `anthropic_cloud` environment, and `GH_TOKEN` is a GitHub token:

```python
session = client.beta.sessions.create(
    agent=reviewer.id,
    environment_id=env.id,
    title="Cookbook audit",
    resources=[
        {
            "type": "github_repository",
            "url": "https://github.com/anthropics/claude-cookbooks",
            "authorization_token": GH_TOKEN,
            "checkout": {"type": "branch", "name": "main"},
        }
    ],
    betas=["managed-agents-2026-04-01"],
)
```

The repository is cloned into the container at session start, by default under `/workspace/<repo-name>`, and its root `.claude/skills/` directory is scanned for skills. Self-hosted sandboxes don't clone GitHub repositories, so use an Anthropic-hosted environment.